A sorted table is easy to mistake for a to-do list. In a Claude API cost report, the top row of the shortlist is the cost-cutting lever with the largest potential saving, which need not be the first change to make: diffs go in with free wins first, then effort and budgets, then model choice. To prevent the confusion, the `/claude-api cost-optimize` workflow captions its shortlist table "ranked by savings ceiling, not application order."